Planning a deployment for a board-game rules assistant, a developer picks Claude Opus 5.6 (`claude-opus-5-6`) in Microsoft Foundry and expects to choose Azure hosting and the Data Zone region scope. Neither fits this model. Claude in Microsoft Foundry has two hosting options, Hosted on Azure and Hosted on Anthropic, which differ in whose infrastructure runs inference. Claude Opus 5.6 is hosted on Anthropic only.

A US Data Zone deployment, which keeps inference within the United States, is available only for deployments hosted on Azure. The developer has two paths. Staying with Claude Opus 5.6 means Anthropic hosting and the Global region scope, and the model's data retention requirement should be checked before deploying. Needing Azure hosting or a US Data Zone deployment means choosing a different Claude model, one that is hosted on Azure.